Three colleagues at a research lab ask for the same off-limits model in Claude Code and compare notes. One got an error, one got a warning and a different model, and one found his choice simply had no effect.

Under an `availableModels` allowlist, which administrators set in managed or policy settings, Claude Code handles a selection that stays blocked according to where it was set:

- **`/model`**: the switch is rejected with an error.
- **`--model` flag, `ANTHROPIC_MODEL` or the `model` setting**: the value is replaced at startup, a warning names the requested and substituted models, and the session starts on the default model.
- **`ANTHROPIC_DEFAULT_MODEL`**: the variable is ignored.

On the Anthropic API and Claude Platform on AWS, a family alias such as `opus` resolves to the newest permitted version of its family when one exists (v2.1.205 and later).